The founder of a meal-planning app estimates what Claude consumes and costs by adding up token counts from her own server logs. The totals miss traffic from teammates' experiments, and she wants an internal dashboard fed by organization-level figures.

Claude Platform's Usage and Cost Analytics API, in beta, serves this for Console and Claude Enterprise organizations alike. Usage comes from `/v1/organizations/analytics/usage` and cost from `/v1/organizations/analytics/cost`. In current Python SDK releases, she reads them through the `list` methods of `client.beta.organization.analytics.usage` and `client.beta.organization.analytics.cost`. The `ant` CLI commands are `ant beta:organization:analytics:usage list` and `ant beta:organization:analytics:cost list`.

Two neighbors are easy to confuse with it. The Claude Enterprise Analytics API shares the `.analytics` accessor but is a separate API. The older reports at `GET /v1/organizations/usage_report/messages` and `GET /v1/organizations/cost_report` are legacy but still supported; they are not in the SDKs and need raw HTTP.